`/design` and `/design-sync` are the two commands that link Claude Code with Claude Design, Anthropic's product for turning ideas into visuals. In a Claude Code session on desktop or in the terminal, this command creates, edits, and syncs design projects:

```
/design
```

This one pulls a design system in from Claude Code:

```
/design-sync
```

A user in Claude Code can also simply ask Claude to turn an idea into a design.